**Q: I'm new to managing Claude Tag with Terraform. What can I configure for a connected Slack workspace?**

In the Anthropic Terraform provider, the `anthropic_beta_claude_tag_slack_workspace` resource has a required `settings` block with six optional attributes: `enabled` (whether Claude is on), `environment_id` (where Claude's sessions run), `guest_policy` (what Claude does while a Slack guest is in a channel), `instructions`, `model` and `reply_mode`.

```terraform
resource "anthropic_beta_claude_tag_slack_workspace" "example_beta_claude_tag_slack_workspace" {
  id = "slws_01Hq8TzW5mKc2YbX7vNd4RfJ"
  settings = {
    enabled      = true
    instructions = "Keep replies short."
  }
}
```

Two cautions apply. Only a channel takes a `reply_mode`, so a workspace update that sends a value for it is refused. Terraform also clears the stored `enabled`, `instructions`, `model`, `environment_id` and `guest_policy` that you leave out, even on the first apply, and a cleared value cannot be restored.